`retry-after` sets the wait for two errors from the Compliance API's Security posture endpoint. One is 429 `rate_limit_error`, whose `error.message` says whether the shared Compliance API rate limit or the endpoint's own lower limit is used up. The other is 503 `overloaded_error` with `error.details.error_code` equal to `posture_evaluation_failed`, meaning the result could not be produced; if it recurs for one organization on later runs, contact Anthropic support once. A 503 with no `error_code` and a 504 `timeout_error` are temporary failures, retried with exponential backoff instead.